**Decision guide: does Claude's Compliance API cover this surface?**

Claude's Compliance API lets an organization's security and compliance teams retrieve data on Claude usage. Coverage depends on the product and on where a session runs. The table shows the statuses that Anthropic gave in August 2026, with the date of each statement.

| Surface | Status | Date stated |
|---|---|---|
| Claude Cowork: desktop, web, mobile | Generally available | August 26, 2026 |
| Claude Code: CLI and desktop | Generally available | August 26, 2026 |
| Microsoft 365 add-ins: Excel, Word, PowerPoint, Outlook | Beta | August 26, 2026 |
| Claude Science | Beta | August 26, 2026 |
| Claude Code on the web | Not included in the beta | August 11, 2026 |
| Claude Code through the Claude Platform | Not included in the beta | August 11, 2026 |
| Sessions on Amazon Bedrock, Google Cloud's Vertex AI, or Microsoft Foundry | Not included in the beta | August 11, 2026 |

The web appears twice with different outcomes. Cowork on the web was listed as generally available on August 26, whereas Claude Code on the web was excluded from the August 11 beta of Cowork and Claude Code coverage.

**If the sessions are on a covered Cowork or Claude Code surface,** the next question is whether the organization has the Compliance API enabled.

- *Already enabled:* query the new session endpoints directly.
- *Not yet enabled:* follow the Compliance API documentation to enable it.

Cowork and Claude Code coverage comes included with the Compliance API. It uses the organization's existing Compliance Access Key, so no separate integration has to be built.